Sometimes a Claude Code sign-in opens no browser and displays a URL to visit yourself. You can finish without repairing anything: load that URL in a browser, sign in, copy the code the browser displays, and enter it at the `Paste code here >` prompt. Claude Code takes this route when it can't open the `127.0.0.1` port that receives the sign-in result, and it prints this notice above the URL:

```text
The browser can't return the sign-in to Claude Code automatically. After you sign in, paste the code shown.
```